**Administrator handoff to the deployment operator**

The last step in trusting a self-hosted Claude Managed Agents deployment for workload authorization grants is a handoff from the authorization server's administrator to the operator. The administrator provides the exact issuer URL, the token endpoint, the scope names and any client ID. The administrator also says whether a service on those ports or on the MCP server's port, such as an admin API, trusts the deployment's network.